# Reviewer comments on a draft plan to retire a Claude API workspace key

**The draft**

> Goal: tidy up old credentials. Our evaluation service uses a legacy workspace key and will soon call the Claude API in two workspaces.
> 1. Delete the workspace key.
> 2. Create a key scoped to the organization.
> 3. Update the secret. No code changes.
> 4. Back up every key's secret through the Admin API.

**On the goal.** State the actual risk. A workspace key belongs to no person or service account, so it remains usable after the people who configured it have moved on. Replacing it improves security and observability.

**On the sequence.** The plan is missing its first step and has its last step at the top. Begin by deciding between a personal key and a service account key. Creation comes second, deployment third, and retirement of the workspace key comes last.

**On step 1.** Deleting is permanent, so it needs a trial run. On the Claude Console's API keys page (`platform.claude.com/keys/api-keys`), disable the old key, confirm that requests keep succeeding, and delete it afterward. Disabling can be reversed unless **Allow creating new API keys** is turned off.

**On steps 2 and 3.** Two workspaces justify organization scope, but "no code changes" is wrong. Each Claude API request made with such a key has to carry `anthropic-workspace-id`. In the Python SDK:

```python
message = client.messages.create(
    model="claude-opus-5-6",
    max_tokens=1024,
    messages=[{"role": "user", "content": "Hello, Claude"}],
    extra_headers={"anthropic-workspace-id": "wrkspc_01AbCdEfGhJkLmNpQrStUvWx"},
)
```

**On step 4.** Drop it. Organization admins can automate key management with endpoints such as List API Keys and Retrieve API Key, but the responses contain only a partly hidden hint and never the secret. Keep `anthropic-workspace-id` out of those calls, because the Admin API refuses it.